An offboarding script that only edits a customer's user profile leaves work undone on Claude Platform. Whether that end customer's requests go out with zero data retention (ZDR) depends on how you send them, and the profile edit won't change it for you. Have the script halt the customer's ZDR traffic first. The profile edit follows: removal of the ZDR eligibility mark, which is skipped when the customer also has Enterprise Frontier Safeguards through you.